**Standing roles for an intake channel in Claude Tag**

A standing role in Claude Tag is an instruction saved to channel memory that tells Claude how to handle requests in a Slack channel as they arrive, so nobody has to write a full prompt each time. A marketing intake channel can use this one:

```text
@Claude remember for this channel: when someone tags you on a request, answer it from the brand guidelines and the marketing process docs, name the doc you used, and route anything the docs don't cover to the right owner with a one-line summary.
```

Because it lives in channel memory, the role covers everyone's threads there.